Viktor is debugging a problem that crosses two codebases: a frontend in one GitHub repository and the backend it calls in another. He has been switching between separate Claude projects and relaying details by hand.

One project can hold both. Claude's GitHub integration allows several repositories in the same project for broader context. In his private project, Viktor selects **+** in project knowledge, chooses **GitHub**, picks the frontend repository and its files, and selects **Add files**, then repeats the steps for the backend. There is one limit: the selected content must fit within Claude's context window. To stay within it, he chooses the files and folders central to the bug from each repository.